# Briefing: `ant apply` in version 1.30.0 of the ant CLI

**What was announced.** On September 3, 2026, Anthropic published a changelog entry titled "Manage agents as code with ant apply." It reported that version 1.30.0 of the ant CLI, a command-line interface, added a command called `ant apply`.

**What the command covers.** Five kinds of resource can be described in files kept in a repository:

- agents
- environments
- skills
- memory stores
- deployments

Once those files exist, the developer runs `ant apply`. The command prints a plan, and the developer approves it.

**Why Anthropic says it matters.** The entry opens with the sentence "Your agents can now change through the same review as your code." That claim rests on where the descriptions live. An agent described in a repository file is changed by editing the file, so a team can review the edit in the same way that it reviews any other change to its code. This is the sense in which the entry's title speaks of managing agents "as code."

**How the entry is classified.** Anthropic's changelog tags the `ant apply` entry with three labels, which indicate where the feature is used and whom it concerns. The surface is CLI, the department is Engineering, and the account type is API.